**Q: If I set `permissionMode` on a subagent in the TypeScript Agent SDK, is that mode guaranteed to be the one it runs under?**

Not unconditionally. The optional `permissionMode` field on an `AgentDefinition` sets the permission mode for tool execution inside that agent, but the subagent inheritance rules determine when the value applies. Check those rules before you depend on it.

The field has the type `PermissionMode`, whose values are `"default"`, `"acceptEdits"`, `"bypassPermissions"`, `"plan"`, `"dontAsk"` and `"auto"`. For example, `"plan"` is planning mode, in which Claude explores and plans:

```typescript
const planner = {
  description: "Use this agent to plan a refactor",
  prompt: "You produce refactoring plans.",
  permissionMode: "plan"
};
```